Bug reports pile up on a board-game rules website. Its developer wants an agent that uses GitHub's tools to handle issues and also has the site's code on hand, and he is unsure which login belongs where when he starts a run.

A Claude Managed Agents session takes the two separately. A vault, which stores credentials for MCP tool servers, holds the GitHub MCP credential and is attached through `vaultIDs`. The repository is mounted through `resources` and carries its own `authorization_token`. In the PHP SDK both go to `$client->beta->sessions->create`, along with `agent`, `environmentID` and `asyncTools`.

```php
$session = $client->beta->sessions->create(
    agent: $agent->id,
    environmentID: $environment->id,
    asyncTools: ['type' => 'enabled'],
    vaultIDs: [$vault->id],
    resources: [[
        'type' => 'github_repository',
        'url' => 'https://github.com/org/repo',
        'mount_path' => '/workspace/repo',
        'authorization_token' => 'ghp_your_github_token',
    ]],
);
```

The agent is created beforehand and referenced by its stored ID.